**When did Ask Aya go live, how many people use it, and what do they ask it?**

Ask Aya, the National Domestic Workers Alliance's (NDWA) support tool built on Claude, launched in March 2026. At the time of Anthropic's case study it had about 2,200 users, and a larger rollout was planned. NDWA's goal is for it to reach 10% of the 2.2 million domestic workers. The requests are concrete: how to ask for time off for a daughter's birthday, how to draft a raise request, or how to write a message to an employer in English when the worker's first language is Spanish.